An event planner generates Confluence pages from a script. Each page needs a heading, a floor-plan picture, a pointer to the venue page and a tag for the colleague in charge. Plain HTML covers only part of this. The confluence plugin's API reference in Anthropic's claude-tag-plugins repository describes Confluence storage format as XHTML with `ac:` and `ri:` namespaced elements for macros and resource links. Headings, text and lists stay plain HTML.

Links use `<ac:link>` around a page, attachment or user resource; the user form is a mention. An inline image wraps an attachment in `<ac:image>`.

```xml
<h2>Section</h2>
<ac:link><ri:page ri:content-title="Other Page" ri:space-key="ENG"/></ac:link>
<ac:link><ri:attachment ri:filename="diagram.png"/></ac:link>
<ac:link><ri:user ri:account-id="ACCOUNT_ID"/></ac:link>
<ac:image ac:width="600"><ri:attachment ri:filename="diagram.png"/></ac:image>
```

He identifies a page by title and space key, an attachment by filename, and a person by account ID.